A local session transcript, in the Claude Compliance API for Claude Enterprise organizations, is a reconstruction built from the Claude API calls captured while a session ran on a user's machine. It holds four kinds of content: user prompts, assistant text, tool calls, and the text portions of tool results. That content is returned as it was sent, apart from size truncation. Credentials, URLs, and personal data are not redacted, so the transcript needs to be treated as sensitive.